# Troubleshooting Claude voice mode: four symptoms

Voice mode is Claude's spoken, two-way conversation feature, in beta on all plans across Claude Mobile, Claude Desktop, and the web. Two of the fixes below use push-to-talk mode, in which you hold a button while speaking and release it when you're done. The default is hands-free mode, in which Claude listens continuously.

**Claude doesn't recognize my voice correctly**
- Find a reasonably quiet place, or switch to push-to-talk.
- Confirm that your device's microphone permissions are enabled for Claude.
- Speak clearly and at a normal pace.

**Claude's responses sound choppy or cut out**
- Check your internet connection, since voice mode works best on a stable one.
- Close other apps that might be using significant system resources.
- Check the battery level. Voice processing uses more power than text.

**Claude stops responding**
- See whether you have reached your usage limits. Voice conversations count toward the regular limits of your subscription plan.
- Leave voice mode and enter it again.
- Verify that your internet connection is stable.

**Claude keeps interrupting me**
- Pause less between thoughts.
- Switch to push-to-talk for more control over when Claude listens.
- Move somewhere quieter if you can, because background noise can sometimes cause false interruptions.

The fixes overlap. Quieter surroundings and push-to-talk appear under both poor recognition and unwanted interruptions. The internet connection appears under both choppy audio and a stalled conversation. Microphone permissions apply to the recognition problem, battery and other apps to choppy audio, and usage limits to a Claude that has stopped responding.